Create Invite (`POST /v1/organizations/invites`), a beta organization endpoint of the Claude API, names specific failures in `error.details.error_code` in the response body. Seven codes come with HTTP status 400: `already_member`, `cannot_invite_emails_with_unverified_domains`, `email_domain_not_allowed`, `invite_already_exists`, `org_member_limit_exceeded`, `rbac_group_grants_owner_access`, and `rbac_group_owner_access_unconfirmed`. One code, `sandbox_egress_restricted`, comes with HTTP status 403. The endpoint can also return the general HTTP errors that any method can return.